Seeing every transition of a Claude Managed Agents session or vault takes more than a notification handler: the application also has to list or fetch the resource and compare it with its own records. The reason is silent loss. If an endpoint fails the final delivery attempt for an event, that event is discarded with no queue behind it and no notice of the gap. Managed Agents webhooks therefore cannot serve as a durable log.